Marcus, a freelance illustrator, pays for Claude Pro and sometimes runs Claude Code from that account. Curious whether Claude knows where he is, he lands on the Anthropic Privacy Center article "Does Claude use my team members' location?" and starts looking for the administrator settings it mentions.

That article is written for a different audience. It covers Anthropic's commercial products, such as Claude for Work and the Anthropic API. Consumer products, meaning Claude Free, Pro and Max, are handled in a separate article, and that remains the case when an account on one of those plans uses Claude Code.

Marcus should follow the link at the top to the consumer article. If he later joined a studio that uses Claude for Work, the team members' article would describe that workplace account.